A human reviewer can only check a support agent's refusal to refund if the reasons are written down. In Anthropic's agent-sdk-workshop customer-support breakout, the typical careful run of ticket T-1050 leaves an internal note saying that the supposed duplicate was actually a past-due catch-up plus the current charge, citing the knowledge base article `kb-duplicate-charges`, and stating "No refund issued." That record exists because the starting system prompt tells the agent to add a note explaining its reasoning.